**Briefing for Buyers: Purchasing Harvey Through the Claude Marketplace**

**Product.** Harvey is a legal AI platform powered by Claude. Its Claude Marketplace listing presents it as a way for lawyers to research, draft, and review legal work faster, using agents built for them.

**Purchase route.** Harvey is available through the Claude Marketplace, and the listing offers a "Request to buy" option. If the buying organization has an existing Anthropic commitment, it can apply that commitment to Harvey. The listing also directs organizations to contact the team to find the right path.

**Terms accepted.** Four actions count as agreement: purchasing, deploying, accessing, or using the product. Any of them means agreeing to comply with the provider's terms of service and with the terms of any applicable open source software licenses bundled with the product.

**Responsibility for product claims.** Providers are responsible for their product descriptions and product content. The notice on the listing states: "Anthropic does not warrant provider content is accurate, complete, or error-free."

**How this applies to a specific claim.** The listing says that Harvey's legal research feature searches across 500+ legal sources in 60+ jurisdictions and returns a clear answer with citations the team can verify. Those coverage figures are part of the product description, so the provider is responsible for them and Anthropic does not warrant them.